**Lab exercise: follow a placeholder out of the sandbox**

*Goal:* prepare a Docker Compose install of self-hosted Claude Managed Agents so that an agent's commands can call `api.github.com` without the secret ever entering the sandbox.

*The mechanism.* An environment variable credential gives the sandbox a placeholder. Requests leave through `cma-egress`, a proxy included in the release archive, which inserts the real value when the request goes to a host that the credential lists. The proxy is off by default, and until it is on the server won't accept this type of credential.

*Step 1.* If you built your own sandbox image, make it start the worker through `cma-with-egress`.

*Step 2.* In the directory containing `docker-compose.yml`, run:

```bash
unset COMPOSE_FILE
echo 'CMA_EGRESS__ALLOWED_HOSTNAMES=api.github.com' >> .env
echo 'COMPOSE_FILE=docker-compose.yml:docker-compose.egress.yml' >> .env
docker compose up --build -d
```

*Check your understanding.*

1. **Why the `unset`?** A `COMPOSE_FILE` variable in the shell overrides the line in `.env`.
2. **How are more hosts listed?** On the `CMA_EGRESS__ALLOWED_HOSTNAMES` line, with commas between them.
3. **Your stack uses a third Compose file. Where does it go?** On the `COMPOSE_FILE` line.
4. **Should `compose.config.yaml` get an `egress` section?** No. `docker-compose.egress.yml` already sets the server's other `egress` settings.
5. **Can a sandbox now reach some other site directly?** No. All of its internet traffic passes through the gateway, which connects only to hosts in the server's `egress.allowed_hostnames` setting. Here that is `api.github.com` alone.